Half of a cloud team uses Windows laptops and half uses Macs. Their plugin maintainer wants Claude Code to recommend the Terraform plugin as soon as Claude opens a Terraform file, and she has started writing one pattern with backslashes, one with forward slashes, and extra ones for uppercase extensions.

A single pattern in the `filesRead` relevance signal is enough. The signal is an array of glob patterns matched against the paths of files Claude has read this session. Matching is forward-slash normalized and case-insensitive, so the variants are unnecessary:

```json
"relevance": {
  "signals": {
    "filesRead": ["**/*.tf"]
  }
}
```

The block belongs in the plugin's entry in `marketplace.json`. It may hold 10 patterns of 256 characters each, and a value over the limit invalidates the whole entry. An administrator has to allowlist the marketplace in managed settings before terminal users get the suggestion.